Finding out who made a given chat project is possible with Get Chat Project Usage (`GET /v1/organizations/analytics/apps/chat/projects`), a beta Claude API endpoint that requires a Claude Enterprise plan and the `read:analytics` scope. Each row carries a user object for the creator, holding `id`, `email_address` and `type`, whose only value is `"user"`. Two situations leave null in place of that object: the creator's account no longer exists, or the project was deleted before attribution was recorded. The object is found in the row's `created_by` field.